"Submitted on behalf of a third-party: [named here]" is the wording that flags work a contributor did not originally create when it is sent to Anthropic, PBC for the claude-code-playground GitHub project. The marking is applied conspicuously, and the work it labels is submitted separately from the contributor's own original Contributions. The wording comes from section 7, Third-Party Work, in version 2.2 of the project's Individual Contributor License Agreement.